A graduate student is collecting passages from old journal articles that were scanned from paper. Her usual script for pulling the words out of a document is not working on these files, and she needs another route.

The PDF skill's REFERENCE.md, part of the research-agent demo in the anthropics/claude-agent-sdk-demos repository, addresses this under text extraction issues. Its fallback for scanned PDFs is OCR, or optical character recognition, which reads text from images of pages. Two Python libraries do the work, `pytesseract` and `pdf2image`, and they are imported like this:

```python
# Fallback to OCR for scanned PDFs
import pytesseract
from pdf2image import convert_from_path
```

From `pdf2image` comes `convert_from_path`, which turns the PDF into images. The `pytesseract` library then supplies `image_to_string`, which reads the text from each image. The reference presents OCR as a fallback for scanned documents, so she turns to it for these articles specifically.